**When I run back-to-back weekly reports, will midnight on the boundary day get counted twice?**

It won't, provided one report's end equals the next report's start. In the Usage and Cost Analytics API (beta), `starting_at` is inclusive and `ending_at` is exclusive. A range of `2026-09-01T00:00:00Z` to `2026-09-08T00:00:00Z` stops just before September 8 begins, and a following range that starts at `2026-09-08T00:00:00Z` picks up from that instant.

Both values are RFC 3339 timestamps with a UTC offset, which the trailing `Z` supplies in these examples. The exclusive end also means that a full September 2026 report ends at `2026-10-01T00:00:00Z`. The usage and cost endpoints follow the same rules.